The Visier integration in the Claude marketplace provides eight tools:

- `search_metrics`
- `search_analytic_objects`
- `search_dimensions_for_metric`
- `search_dimensions_for_analytic_object`
- `search_filter_dimension_members`
- `search_analytic_object_properties`
- `aggregate_metric_values`
- `list_analytic_object_property_values`

Six of the names begin with `search_`, one with `aggregate_` and one with `list_`. The integration is for asking Vee questions about people and work data in Visier, and it requires a Vee subscription.